**Decision Guide: Three Problems Law&Company Faced While Building SuperLawyer**

Law&Company builds SuperLawyer, an AI legal assistant for South Korean lawyers that runs on Claude. Anthropic's case study on the company records three problems and how each was handled.

**Problem 1: choosing a model for Korean legal writing.**
Law&Company did not settle on a model until it had evaluated several. It picked Claude for its performance in Korean legal documentation and for its technical capabilities. CEO Bon-hwan Kim's explanation was that Claude's knowledge and understanding of legal matters, combined with extensive training in Korean, enabled it to outperform other models in producing high-quality legal writing. That judgment is Kim's, and it is not tied to a named version. Claude 3.5 Sonnet appears in the account only as one of the product's recent improvements.

**Problem 2: limiting hallucination where rights are at stake.**
Legal work involves citizens' fundamental rights, which made minimizing AI hallucination crucial. The company's response was a Retrieval Augmented Generation (RAG) system, through which Claude consults relevant legal data before answering. Because each user request is unique, Claude's function-calling capabilities help arrange information in the order that the request calls for.

**Problem 3: keeping up with a surge in users.**
Rapid growth brought scaling challenges early on, and the platform needed its API usage limits expanded. Anthropic's customer service team provided support, and Law&Company fixed the issues quickly so that the service stayed reliable.